The IPGeolocation.io MCP Server, ipgeolocation.io's official plugin in the Claude marketplace, offers two tools each for timezones, astronomy and user agents. Timezone lookups and conversions use `get_timezone` and `convert_timezone`. Astronomy data comes from `get_astronomy` and `get_astronomy_time_series`. User-agent parsing is done with `parse_user_agent` and `bulk_parse_user_agent`.